`kind()` is available on `anthropic::StreamError::Event` in the Claude API Rust SDK. The variant represents an API error that shows up in the middle of a stream, meaning after a request opened with `client.messages().create_stream(params)` has started. Code that handles the variant can call `kind()` on it to inspect the error. The SDK does not retry a stream after it starts, so the program's own handler determines what happens next.